**When Claude uses WebFetch behind a self-hosted Agent Proxy, the request is anonymous, right? I figured credentials only got attached to other traffic from the session.**

That's mistaken. The self-hosted Agent Proxy adds a host's credential to requests from Claude's WebFetch tool too, so a fetch to a host that has a credential at the proxy goes out with that credential.

This matters if you tried to fence off such a host with `deniedDomains` in Claude Code's sandbox settings. Those lists apply to sandboxed shell commands, and WebFetch can still reach the host when the proxy allows it. Block the host at the proxy, with runners kept under the runner egress rule, or disable the tool by adding `WebFetch` to `permissions.deny` in the managed settings that reach your sessions.